**My Claude Code spinner says "Auto mode check unavailable" and is counting down. Is it frozen? Can I get out of it?**

It isn't frozen. You're looking at a deliberate pause. When server-side classifier review gives Claude Code no usable verdict for an action in auto mode, the result is a `gave no verdict` denial, and ahead of some of those denials Claude Code waits so that Claude doesn't fire off its next attempt right away. In an interactive session, that wait appears in the spinner as `Auto mode check unavailable` along with a countdown.

If you'd prefer not to wait, press `Esc`, which interrupts the turn. As for retries, the remainder of the denial message tells Claude whether a single retry can help.